**Symptom guide: naming mistakes on a Helm install of the MCP tunnel stack**

These entries cover Helm deployments of the Claude Enterprise MCP tunnel stack.

*The documented commands can't find the Deployment, Secret or Job.*
Check the release name. When it doesn't contain `mcp-tunnel`, the Deployment, Secret and Job names begin with `<release-name>-mcp-tunnel`. A release called `tools`, for instance, produces names starting with `tools-mcp-tunnel`, which the commands in Anthropic's MCP tunnel guides don't find. Keep `mcp-tunnel` inside the release name, as in `mcp-tunnel-3`.

*A stack that was running was replaced during a new install.*
Reusing the name of an existing install can replace the running stack. If `mcp-tunnel` is already taken, leave that install alone and pick another name, such as `mcp-tunnel-3`, for the new one.

*A maintenance command acted on the wrong install.*
The name substitution lasts beyond setup. For the new install, its name takes the place of `mcp-tunnel` in each step and command, during setup and in all later work. The substitution is for the new install only; commands aimed at the older install keep using `mcp-tunnel`.

*The certificates' Secret isn't under the name you looked for.*
On Helm, the new name serves as both the release name and the namespace, and the Secret that holds the certificates takes that same name. An install named `mcp-tunnel-3` therefore has a certificates Secret named `mcp-tunnel-3`.

*The older install's files were overwritten.*
Both installs use files called `values.yaml` and `rendered.yaml`. Do the new install's work in a new directory so that the existing install keeps its own copies.